**Q: Our internal HR bot on the Claude API sits idle most of the afternoon, then someone asks a question and waits noticeably longer than usual. Anything aimed at exactly that?**

Yes. A slow first request after a quiet spell is the case for three prompt caching techniques: pre-warming the cache, choosing a longer cache duration, and sending keep-alives. Every one of the three is billed, so treat them as paying for a shorter first wait.

Check two things before spending. First, the traffic has to have real gaps, because steady traffic gains nothing from these techniques. Second, the prefix (the leading part of the prompt that is cached) has to be long, because a short prefix gains nothing either. A bot with idle afternoons and a long prefix is a reasonable candidate to measure.